**Getting the Sign in with Google Cloud page to appear**

An administrator may want users to see a **Sign in with Google Cloud** page the first time they open Claude Desktop on 3P with Google Cloud's Agent Platform (formerly Vertex AI). If a deployment shows no such page, one known cause is a half-finished OAuth configuration, such as a client ID without a secret or a secret without a client ID. The app offers in-app Google sign-in only after the administrator sets `inferenceVertexOAuthClientId` together with `inferenceVertexOAuthClientSecret`.